Running a pulse survey involves several steps: creating it, scheduling it or sending it right away, nudging the people who have not answered, and analyzing what came back. A Windmill user can carry out every one of those steps by asking Claude. The tool that makes this possible is the Windmill HR connector, which ties Claude to the Windmill performance review platform.